**Swapping our rules-based ticket router for one built on Claude. Do I have to throw out the KPIs we already report and invent AI-specific ones?**

No. LLM-specific criteria such as classification consistency and explainability go alongside a set of general support metrics that are useful whether or not an LLM does the routing. There are ten of them: routing accuracy, time-to-assignment, rerouting rate, first-contact resolution rate, average handling time, customer satisfaction scores, escalation rate, agent productivity, self-service deflection rate, and cost per ticket. Any of these you already report still apply to the Claude router. Work with your support team to give each criterion you choose a measurable benchmark, threshold, and goal.